**Which beta header goes with the Access bundle endpoints?**

*I want a nightly job to sync the GitHub repos in our Claude Tag Access bundle with a list we maintain. Plugins too, if possible. What do I send?*

Send the `experimental-claude-tag-2026-10-21` beta header. On December 3, 2026, the Claude Tag API gained endpoints for both things you mention: the GitHub repositories in an Access bundle and the plugins in it. Each of the two can be read and can be replaced, so your job can read what the bundle holds now, compare that with your list, and replace it when they differ.

At that date the endpoints were in beta and were for Claude Enterprise organizations.